# Design Note: Launching Local MCP Servers from a Host Application

**Context.** Our host application acts as a Model Context Protocol (MCP) client and starts servers on users' workstations over stdio, the transport that most local servers use. We spawn each server as a subprocess and exchange messages through stdin and stdout.

**Assumption 1: the transport gives us no boundary.** A stdio server and its client run side by side with the same privileges, in a single trust domain. The MCP SDKs assume full trust between stdio peers by design, and the protocol does not defend us from the server or the server from us. We must not describe stdio as a sandbox.

**Assumption 2: machine access is set by the launch.** What a server can reach on the user's machine depends on how the process is run, and MCP has no say in it. Responsibility for isolation rests with the host application and with whoever operates the machine. Any reduced-privilege mode needs a real enforcement mechanism, meaning a container, sandbox or VM. The decisions that matter, which are what gets installed and how it runs, happen before launch.

**Requirement: show the command.** SEP-1024 requires clients with one-click installation of local servers to show the exact command before it runs. We will do so, while recognizing that the dialog helps only a user who knows what to look for.

**Risk: legitimate components.** Isolation should not be reserved for suspicious servers, because an unmodified, legitimate server or bridge can be the attacker's entry point. A bridge is a local component that connects a stdio client to a remote server, and such bridges have had critical flaws triggered by nothing more than connecting to a malicious endpoint. Local developer tools listening on a port have also been exploited directly from a web page.